**Decision guide: connecting business tools to Claude for Small Business**

Claude for Small Business is a plugin for Claude Cowork that connects Claude to the tools an owner already uses and handles back-office work. It was built alongside QuickBooks, PayPal, HubSpot, Canva, DocuSign and others, and launched in May, according to a September 10, 2026 article by Lina Ochman, Anthropic's Head of U.S. SMB. The answers below are hers.

**Is hesitation about data common?** Yes. Data security was the most-cited barrier to AI adoption in Anthropic's pre-launch survey of 503 small business decision-makers. On the Claude SMB Tour, Anthropic's workshop series for owners, privacy, security and governance questions came first at every stop.

**What does doubt cost?** In Anthropic's product data, Ochman says, owners confident enough to connect their tools get far more value, and adoption stalls where doubt remains.

**Are conversations used for training?** Owners control whether their conversations are used to improve Claude. On Team and Enterprise plans, Anthropic does not train on them by default.

**Will staff see more than they do now?** Existing permissions carry over. An employee who can't see something in QuickBooks today can't see it through Claude.

**Where should a person stay involved?** The most advanced adopters Ochman met kept someone in the driver's seat on purpose, in three different places:

- *Before rollout:* HireEffect, a Dallas back-office firm of 20 people handling clients' payroll data, first built PII (personally identifiable information) redaction and a registry of every Claude workflow.
- *At review:* KBSO Consulting, a women-led Indianapolis engineering firm of 40, has new hires review every Claude-generated summary as on-the-job training.
- *At sending:* a New Jersey branding agency run by a husband and wife automated proposal through contract, yet a human presses "send" on every prospecting email.